# Memo to the network team: what our forward proxy must do for MCP tunnel setup

We are installing an MCP tunnel for Claude Enterprise, and its setup component has to reach Anthropic through the forward proxy you manage. Several setup failures trace back to network controls, so please check the items below.

**Where the evidence is.** A failed run logs `init failed` followed by the cause. When a status code comes after `registering certificate`, that code decides the fix. On our Helm install, named `mcp-tunnel`, the log comes from:

```bash
kubectl -n mcp-tunnel logs job/mcp-tunnel-setup
```

**Pass the `anthropic-beta` header.** A proxy that removes it can cause a 401, so that is the first check before anyone replaces a token. It is also one of two checks for a 404 whose message is something other than `Tunnel not found`. The other check is ours: the images must have passed release verification.

**Traffic inspection.** If the cause reads `certificate signed by unknown authority`, start from "Choose what the forward proxy inspects" and follow the forward proxy page it leads to. At **Continue the deployment**, pick the case for a failed setup.

**Organization restrictions.** A 403 needs its message read:

- `Permission denied` means we need a new setup token. Either another API key was stored, or our plan or compliance configuration rules out tunnels.
- `Tunnel management API is not enabled` goes to the Anthropic account team.
- Any other wording points to a restriction our organization uses, and a fresh token changes nothing. For the IP allowlist and Tenant Restrictions, we apply the fixes listed for `HTTP 403 Forbidden`.

Once a cause is corrected, we run setup again unless the fix names a different step.